**`federation_rule_id` path parameter**

`federation_rule_id` is the only path parameter of the Claude API's Get Federation Rule endpoint, `GET /v1/organizations/federation_rules/{federation_rule_id}`. It is a string holding the ID of the workload identity federation rule to retrieve. Such IDs begin with the prefix `fdrl_`, as in `fdrl_01SDCCSbTxrXDpWc1phhtcfK`. The endpoint needs an OAuth access token with the `org:admin` scope and does not accept Admin API keys.